A workspace ID identifies one workspace in Claude Models on Google Cloud (Anthropic managed), and every workspace has its own. The ID that you set for a request decides ownership: files, skills, batches, Claude Managed Agents sessions and other workspace resources belong to the workspace with that ID. For example, a batch created by a request that carries the Default Workspace's ID belongs to the Default Workspace, the one that setup creates.